Building a direct integration with the Claude Messages API, without an Anthropic client SDK, means taking on the processing of streamed server-sent events in your own code, although the SDKs are the recommended route for streaming. Such code must recognize the start and end of the message, named `message_start` and `message_stop`. Between them, each content block runs from `content_block_start` to `content_block_stop` with possibly many `content_block_delta` events inside, and at least one `message_delta` precedes the final event.